**Q: We have `disableSideloadFlags` on, but our iOS developers need Xcode to hand its MCP server to Claude Code. Do we have to turn the setting off?**

You can leave it on. Claude Code has a setting for this case, `allowedMcpConfigFlagServers`, which lets an app such as Xcode pass an MCP (Model Context Protocol) server to Claude Code while `disableSideloadFlags` is on.

The scope of `allowedMcpConfigFlagServers` is `Managed`, which means it goes only in the settings your organization deploys. Your developers can't add it through their user, project, or local settings files, so the change has to come from whoever manages the organization's Claude Code settings.